A controller worries that directors will spot a slide contradicting another before she does. What should she ask an AI assistant to check? Alice Fong of Anthropic's corporate finance and strategy team gives Claude Cowork two jobs for Anthropic's quarterly board deck. She hands over the file and asks it to validate that every number and claim reconciles to a single source of truth. She also asks it to read the narrative the way a board member would, flagging places where it contradicts itself or assumes context the reader doesn't have. Fong wrote in May 2026 that Claude catches things she would otherwise miss, and that it does so every time the numbers move rather than only once.